Being a Claude Enterprise organization is the condition for working with RBAC Groups over the Claude API. An organization that is not on Claude Enterprise does not have this capability, including the call that creates a group (`POST /v1/organizations/rbac_groups`). The set of endpoints under this limit is called the RBAC Groups API, and it sits with the beta organization endpoints.